At the end of each month, Tomás, who supervises a restaurant's kitchen and floor staff, has to sort out who showed up, who took days off and how many hours each person logged. He wants to know whether an AI assistant could handle all three kinds of information or only basic staff details.

The Zoho People MCP connector, listed on the Claude Marketplace, lets AI assistants interact with employee and HR data through natural language. According to its listing, it "can manage employee records, attendance, leave, timesheets, and HR-related information."

That list matches his monthly chores. Who showed up falls under attendance, days off fall under leave, and logged hours fall under timesheets. Details about each staff member belong to employee records. To work with these areas in plain sentences, Tomás selects Add to Claude on the Zoho People listing.